**Why do the C# and Java SDKs have two classes called `ModelListParams`, and which one accepts betas?**

One serves the non-beta Models methods and the other the beta ones. In the Claude SDK versions for API version `2026-10-21`, the non-beta `ModelRetrieveParams` and `ModelListParams` lose their betas members, so the same-named classes in the beta namespace are the ones you need.

C# swaps `Anthropic.Models.Models` for `Anthropic.Models.Beta.Models`:

```csharp
using Anthropic.Models.Beta.Models;

var page = await client.Beta.Models.List(new ModelListParams { Betas = [beta] });
```

Java imports from `com.anthropic.models.beta.models` instead of `com.anthropic.models.models`:

```java
import com.anthropic.models.beta.models.ModelListPage;
import com.anthropic.models.beta.models.ModelListParams;

ModelListPage page = client.beta().models().list(ModelListParams.builder()
    .addBeta(beta)
    .build());
```

Change the method path and the import together.